**We build on the Claude API through a Claude Console organization. I assumed the Spend Limits API would let me cap each teammate there. Which key do I generate?**

No key will make that work, because the Spend Limits API isn't offered to Claude Platform (Claude Console) organizations. It is restricted to organizations on a Claude Enterprise plan, and being on that plan is the first prerequisite for calling any of its endpoints.

The members it governs are the members of a Claude Enterprise organization, and it authenticates with an Enterprise Admin API key that the primary owner creates in claude.ai. If your company also has a Claude Enterprise organization, you can manage that organization's members with the Spend Limits API. Your Console organization remains outside its reach.